**What exactly has to stay frozen for an earlier `thinking` block to keep working in a multi-turn Claude conversation?**

Everything in the prefix ahead of it. Preserved thinking, on the Claude Messages API, keeps a `thinking` block valid only while three things stay unchanged: the `system` prompt, the `tools`, and the messages that come before the block. An edit to any one of them invalidates the block. Rewording an earlier user message counts, as does changing a tool definition or altering the system prompt between turns. If you aren't sure whether your integration is affected, `/claude-api preserved-thinking-migration` in Claude Code checks that first, then finds the edits. Its test requests are billed, and it asks for approval before sending them.